The marketing-claims-review skill in Anthropic's claude-for-legal product-legal plugin runs its review in four steps. First, extract every sentence or phrase that asserts a fact, makes a comparison or promises something, leaving pure puffery off the list. Second, classify and check each claim. Third, check the copy against the product by consulting the PRD (product requirements document) or asking the PM (product manager). Fourth, produce the output. The third step targets a common drift in which copy was written from an early spec, the product changed, and nobody updated the copy.